To find which granular OAuth scope a Zoom API endpoint takes, such as creating a Zoom Phone site or reading a Zoom Phone user's profile, a developer working with the Zoom plugin for Claude can consult endpoint-to-scope tables kept inside the plugin. Those tables cite Zoom's page at developers.zoom.us/docs/integrations/oauth-scopes-granular/, and their Zoom Phone coverage includes Sites and Users groups. They are stored in Anthropic's knowledge-work-plugins repository at this path:

```
partner-built/zoom-plugin/skills/oauth/references/granular-scopes.md
```